Teams that reach Claude through Claude Platform on AWS can reuse a stored file in two ways: by citing its `file_id` in a Messages API content block, or by giving it to a Managed Agents session, for example as a file mounted in the session's sandbox. Model choice does not narrow these options, because all models are covered in both cases. The upload-once storage that makes this possible is called the Files API.